**Where Claude Code's auto mode stays opt-in**

Auto mode, a mode for Claude Code sessions, stays opt-in on six offerings: Claude Enterprise, the Claude API, Claude Platform on AWS, Amazon Bedrock, Google Cloud, and Microsoft Foundry. Opt-in means that it has to be chosen rather than being on by default. Anthropic stated this in the same changelog entry that announced auto mode as the default for new sessions on Pro, Max, and Team plans starting August 14.